# Denying Connector Requests in a Claude Enterprise organization

Members of a Claude Enterprise organization can ask for a connector that is listed in the connector directory. The Connectors API, part of the Claude API, represents these asks as a Connector Request, whose object type is `BetaConnectorRequest`. One Connector Request gathers every request that the organization's current members made for a single directory connector. If several members ask for the same connector, there is still one object for that connector.

A Connector Request has no ID of its own. It is addressed by `directory_connector.id`, the ID of the connector's listing in the directory, which starts with `mcpd_`. Connector Request Blocks, which stop members from asking for a connector, carry the same `directory_connector.id`. That value is also the path parameter of the endpoint that turns a request down:

```
POST /v1/organizations/connector_requests/{directory_connector_id}/deny
```

Because the unit is the connector, one call denies every member who is waiting on it. Members receive no email about the decision. They see the outcome in claude.ai.

The endpoint takes one optional body parameter, the boolean `block`. With the default of `false`, the call only denies. With `true`, it also sets a Connector Request Block, and members can no longer ask for that connector.

The Connectors API is in beta, and each call must send the header `anthropic-beta: ce-connectors-2026-09-16`. It serves Claude Enterprise organizations only. Claude Platform (Claude Console) organizations cannot use it, and neither can organizations with HIPAA readiness enabled.